An engineer building a newsroom research tool has one agent directing several assistants. Editors need answers before a deadline, and nothing in her setup tells the agents that minutes are passing.

She can begin from the Claude Cookbook recipe "Multi-agent teams under latency pressure and budgets" (September 2026). It provides starter code for a lead-and-helpers agent team with a shared wall-clock, so the lead and its helpers work from the same time. The recipe shows two ways to make time matter to the agents. The first is a time-matters sentence, which states that time is important. The second is a latency budget placed on the clock line, the line that carries the wall-clock. She can adapt the starter code to her team and choose either approach.